**Q: Config to kill users' hooks but keep our one guard plugin's hooks? Claude Desktop on 3P.**

Deploy Claude Code managed settings that block users' hooks and that install and enable the plugin themselves. This `managed-settings.json` does both:

```json
{
  "parentSettingsBehavior": "merge",
  "allowManagedHooksOnly": true,
  "extraKnownMarketplaces": {
    "acme-internal": {
      "source": { "source": "git", "url": "https://git.acme.example.com/claude-plugins.git" }
    }
  },
  "enabledPlugins": {
    "prompt-guard@acme-internal": true
  },
  "env": {
    "CLAUDE_CODE_SYNC_PLUGIN_INSTALL": "1"
  }
}
```

Replace `acme-internal` with the `name` in your marketplace's `marketplace.json`, and `prompt-guard` with the plugin's name in that file. The plugin's files stay in the marketplace repository, under a relative `source` path. If `userPluginMarketplacesEnabled` is `false`, or the managed settings already have a `strictKnownMarketplaces` list, add the same `source` object to `strictKnownMarketplaces` in this file. Should the clone fail, the session continues without the plugin's hooks and the conversation doesn't say so.